Hana manages paid promotion for a small publisher, and her worry about letting an AI tool touch her ad accounts is simple: what if it builds a campaign and the money starts leaving before she has checked it?

Social Ads by OG, a Claude marketplace plugin for TikTok, LinkedIn, Meta, Snapchat, Pinterest and Reddit ads, does act on live accounts, and its listing describes two safeguards. New campaigns start paused, except on LinkedIn, where they start as drafts. Account changes show a preview first. So if Hana has Claude set up a Pinterest campaign for a new cookbook, it is created in a paused state; a LinkedIn campaign for the same book would sit as a draft. If she asks for a change to an account, she sees the preview before the change.